**`Anthropic.Core`, `System.Diagnostics` and the other tracing imports (Anthropic C# SDK)**

`Anthropic.Core` supplies `OpenTelemetryContentMode` to code that traces the Anthropic C# SDK with OpenTelemetry. `System.Diagnostics` provides `ActivitySource` and `Activity`, while `OpenTelemetry.Context.Propagation` holds `TraceContextPropagator` and `PropagationContext`. The remaining three imports in Claude API tracing code for C# are `Anthropic`, `OpenTelemetry` and `OpenTelemetry.Trace`.

```csharp
using Anthropic;
using Anthropic.Core;
using System.Diagnostics;
using OpenTelemetry;
using OpenTelemetry.Context.Propagation;
using OpenTelemetry.Trace;
```